**Shaping a memory listing in Terraform**

Five optional settings adjust how the Anthropic Terraform provider lists a memory store. `path_prefix` restricts results by path, `depth` controls how far below that prefix to go, `max_items` caps the count, `view` decides whether content is included, and `betas` adds values to the `anthropic-beta` header. Whichever are set, the results arrive in the read-only `items` attribute list. These five arguments and that list belong to the `anthropic_beta_bedrock_memories` data source.

```hcl
data "anthropic_beta_bedrock_memories" "notes" {
  memory_store_id = "memstore_..."
  path_prefix     = "/notes/"
  view            = "full"
}
```